Every outgoing Claude API call at Leila's company lands in one shared log, responses included. She is the on-call engineer and wants a filter that picks out the lines where a vault was removed and tells her which one it was, without matching on URLs.

Responses from the beta Delete a Vault endpoint (`DELETE /v1/vaults/{vault_id}`) make this simple. The endpoint returns a `BetaManagedAgentsDeletedVault` object, a confirmation of the deletion. Its `type` field is always the string `"vault_deleted"`, and its `vault_id` field holds the unique ID of the vault that was deleted, in the `vlt_...` format.

```json
{
  "id": "vlt_011CZkZDLs7fYzm1hXNPeRjv",
  "type": "vault_deleted",
  "vault_id": "vlt_011CZkZDLs7fYzm1hXNPeRjv"
}
```

Leila's filter matches `type` equal to `"vault_deleted"` and prints `vault_id`. She skips the `id` field because it is deprecated and repeats the same value.